Hana has just launched a line of reusable water bottles and wants hikers with an audience to post about them for pay. She has never organized anything like it and needs instructions for the creators as well as a rule for what they earn.

The run-creator-campaign skill, included in the Hermoso Creators & Affiliates plugin in the Claude marketplace, sets up and runs a Hermoso creator campaign, meaning one where the brand pays creators for posts about it. Its listing names writing the brief and picking the payout model among the steps. The brief is the set of instructions Hana needs. The payout model is one of three: per 1,000 verified views, per approved post, or a pool. Once creators submit, the plugin's review-campaign-posts skill reviews the posts waiting for a decision.